Links to agreement PDFs arrive in a newsroom's investigations tool, often with spaces in the file names. Reporters want summaries from Claude, and the developer currently downloads each file by hand and copies out the text.

Anthropic's legal summarization example prepares documents for the Claude API by extracting the PDF's text and cleaning it, all in memory, in Python:

```python
from io import BytesIO
import re

import pypdf
import requests


def get_llm_text(pdf_file):
    reader = pypdf.PdfReader(pdf_file)
    text = "\n".join([page.extract_text() for page in reader.pages])
    text = re.sub(r"\n\s*\d+\s*\n", "\n", text)
    text = re.sub(r"\s+", " ", text)
    return text


url = url.replace(" ", "%20")
response = requests.get(url)
document_text = get_llm_text(BytesIO(response.content))
```

Spaces in `url`, the link to the PDF, become `%20`. The first regular expression drops page numbers and the second collapses extra whitespace. The resulting `document_text` is ready to go into the summarization prompt.